# Three Enumerations in the Zoom Video SDK for Linux

The Zoom plugin, a partner-built Claude plugin in Anthropic's knowledge-work-plugins repository, includes an API reference for the Zoom Video SDK on Linux. Among the C++ enumerations it documents are three short ones, covering video resolution, recording state and the memory mode for raw data. An enumeration (enum) is a type limited to a fixed list of named values.

Resolution is expressed with `ZoomVideoSDKResolution`, which has five values running from 90P up to 1080P:

```cpp
enum ZoomVideoSDKResolution {
    ZoomVideoSDKResolution_90P,
    ZoomVideoSDKResolution_180P,
    ZoomVideoSDKResolution_360P,
    ZoomVideoSDKResolution_720P,
    ZoomVideoSDKResolution_1080P
};
```

`RecordingStatus` also has five members. Its values use the short prefix `Recording_` instead of repeating the type name, and they cover start, stop, pause, connecting and a full disk:

```cpp
enum RecordingStatus {
    Recording_Start,
    Recording_Stop,
    Recording_Pause,
    Recording_Connecting,
    Recording_DiskFull
};
```

The smallest of the three is `ZoomVideoSDKRawDataMemoryMode`, which offers two memory modes for raw data, stack and heap. Its value names append `Stack` or `Heap` directly to the type name, with no underscore:

```cpp
enum ZoomVideoSDKRawDataMemoryMode {
    ZoomVideoSDKRawDataMemoryModeStack,
    ZoomVideoSDKRawDataMemoryModeHeap
};
```

The SDK's definitions are spread over three headers. The reference describes `zoom_video_sdk_def.h` as the header for structures and enums. Platform definitions are in `zoom_video_sdk_platform.h`, and the raw data types are in `zoom_sdk_raw_data_def.h`. That last filename begins with `zoom_sdk_` rather than `zoom_video_sdk_`, which makes it the one essential header with a different prefix.